Elevator technicians open PDF service bulletins on a tablet and ask Claude about fault codes. The developer wants a tap on an answer to open the right page, but the tablet's viewer component counts pages from zero. Some bulletins also contain wiring drawings.

The citations feature of the Claude API supplies the location. With `citations.enabled=true` on a PDF document, the API extracts the text and chunks it into sentences. Each citation to that PDF then identifies a range of page numbers that is 1-indexed: the first page is page 1. The end page number is exclusive. For a zero-based viewer, the app subtracts one from the start page before navigating.

The wiring drawings can't be referenced this way. Claude can't cite images in PDFs, so only the extracted text can appear as support for an answer.